`aws bedrock get-account-data-retention` is the AWS CLI command that shows an account's current data retention mode on Amazon Bedrock's `bedrock-runtime` endpoint:

```bash
aws bedrock get-account-data-retention --region us-east-1
```

When you set up zero data retention (ZDR) for end customers, run it and write down the result before changing the mode to `none`. The recorded value lets you restore the earlier mode. This step of ZDR setup applies to every AWS region that you use.